A proposal can resemble an AI use case that a team has already registered without being the same thing. The instruction to Claude for that situation is to borrow the registered entry's classification while telling the user that it is borrowed, and that the new proposal may need its own assessment if its scope turns out to be meaningfully different. Anthropic's ai-governance-legal plugin, in the claude-for-legal repository, calls this outcome a near match, one of the results of the registry lookup step in its use-case-triage skill.